**Q: How do I send off a batch Scribe job in Zoom's AI Services API, and how do I see the batch jobs afterwards?**

Both actions share one path and differ by HTTP method, according to the AI Services endpoint inventory in the Zoom plugin, a partner-built Claude plugin in Anthropic's knowledge-work-plugins repository:

```
POST /aiservices/scribe/jobs   submitBatchAsr
GET  /aiservices/scribe/jobs   listBatchJobs
```

A POST to `/aiservices/scribe/jobs` submits a batch Scribe job; the inventory summarizes it as "Submit Batch Scribe Job" and gives the operation ID `submitBatchAsr`. A GET on the same path lists batch jobs, with the summary "List Batch Jobs" and the operation ID `listBatchJobs`. The base URL for the API is `https://api.zoom.us/v2`, and the inventory says authentication uses a Build-platform JWT.